**What `allowManagedHooksOnly` blocks in Claude Code**

With the managed setting `allowManagedHooksOnly` at `true`, Claude Code blocks user hooks, project hooks and local hooks. It also blocks hooks declared in agent frontmatter, along with hooks and mods from installed plugins other than those that managed settings force-enable. Mods are plugins whose code registers hooks, and the mods built into Claude Code are exempt: they keep running. When the goal is narrower and only users' mods should be blocked, the administrator sets `allowManagedModsOnly` instead.